No action is needed when a subagent of the main agent is already running in the background in the Claude Code extension for VS Code: Claude isn't held up by it, and you can continue your work. Such a subagent has no **Run in background** action under it, and lacking the action is the default for most subagents in VS Code. To confirm the reason for a particular subagent, see whether it branches from the main agent in the agent map.